The `design-handoff` skill in Anthropic's design plugin (GitHub repository anthropics/knowledge-work-plugins) includes a Responsive Behavior table in its output template. The table uses three breakpoints: desktop above 1024px, tablet from 768 to 1024px, and mobile below 768px. The desktop row holds the default layout, and the other two rows record what changes.

```markdown
### Responsive Behavior
| Breakpoint | Changes |
|---|---|
| Desktop (>1024px) | [Default layout] |
| Tablet (768-1024px) | [What changes] |
| Mobile (<768px) | [What changes] |
```